Fifteen models from four families can script your tool calls in the Messages API on Claude Platform on AWS. Fable contributes Claude Fable 5, 5.1, and 5.2. Opus contributes Claude Opus 4.5, 4.6, 4.7, 4.8, 5, 5.5, and 5.6. Sonnet adds Claude Sonnet 4.6, 5, 5.5, and 5.6, and Claude Haiku 5.5 completes the set. No Mythos model appears, whether 5, 5.1, 5.2, or Preview. The feature is programmatic tool calling, which requires the code execution tool at `code_execution_20260120` or later.